The `creating-financial-models` skill, published in Anthropic's claude-cookbooks repository as the "Financial Modeling Suite", states that its model automatically performs five quality checks:

1. Balance sheet balancing checks
2. Cash flow reconciliation
3. Circular reference resolution
4. Sensitivity bound checking
5. Statistical validation of Monte Carlo results